An engineer maintains the C# backend of a coding-assistant product that serves company accounts through the Claude API. His monitoring dashboard has turned one account red. The company was approved for Enterprise Frontier Safeguards (EFS) months ago, but its user profile now shows `rejected`, and he isn't sure whether to wait or act.

The value comes from `programs.efs.status` on the customer's user profile, spelled `Programs.Efs.Status` in C# and Go. When it reads `rejected`, the platform should move that customer's traffic off EFS. Anthropic can refuse requests from a customer whose approval was withdrawn when those requests arrive in a workspace with EFS on, so leaving the traffic there invites failures.

One exception applies. For a customer who gets zero data retention (ZDR) instead of EFS, the platform follows the rules for stopping ZDR.